**How Claude Code decides whether an MCP server may load**

Administrators control Model Context Protocol (MCP) servers in Claude Code with two settings: `allowedMcpServers`, a list of permitted servers, and `deniedMcpServers`, a list of forbidden ones. Each server passes through three checks, always in the same order, before it loads. Servers deployed through `managed-mcp.json` enter this sequence too.

1. **Merge.** Claude Code gathers allowlist entries from every settings scope into one list. An administrator who sets `allowManagedMcpServersOnly` to `true` in managed settings changes this step: allowlists written anywhere outside managed settings no longer count.
2. **Denylist.** A server is blocked if it matches a `deniedMcpServers` entry in managed settings, in user settings, or in settings passed with the `--settings` flag. An allowlist match can't rescue it.
3. **Allowlist.** When an `allowedMcpServers` list is set, the server has to match an entry appropriate to its type, unless it belongs to a group that skips this check.

The order explains the precedence. Because the denylist is consulted before the allowlist, a server on both lists stays blocked.

Evaluation isn't limited to the first load. Claude Code repeats all three checks when a user reconnects a server, or re-enables a disabled one, in `/mcp`.

One kind of server stands outside the sequence. The app that starts a session can register in-process servers of `type: "sdk"`, and these skip the merge, the denylist and the allowlist alike. The desktop app's connectors are the exception to that statement, since they follow their own rules.